# Signing in to AWS on the SSH host

AWS sign-in on the host is the user's job when the host's profile for a Claude Desktop SSH remote session on Amazon Bedrock needs one. The user signs in from a terminal on the host, and single sign-on requires version 2 of the AWS CLI there. Claude Desktop can't sign in on the host or renew that sign-in. Once it expires, turns fail until the user signs in on the host again. Host-profile sign-in needs Claude Desktop 7.37095.0 or later and a Linux or macOS host.